A developer building a help assistant for a bicycle repair shop has a library of maintenance articles. She pastes article text into the prompt and asks Claude to write "[Article 3]" after each claim, then parses those markers with a regular expression that breaks often.

The Claude API has a content block made for this job: the search result block, with `"type": "search_result"`. It lets Claude cite her own material in the same manner that it cites web search results. She gives every block a source and a title, and each citation in the answer carries those values back. The feature is intended for RAG (Retrieval-Augmented Generation) applications, where retrieved documents ground the answer and need attribution.

```json
{
  "type": "search_result",
  "source": "https://example.com/chain-care",
  "title": "Chain Care Basics",
  "content": [{"type": "text", "text": "Wipe the chain after wet rides."}],
  "citations": {"enabled": true}
}
```